A warehouse robot dispatcher written in C# gives Claude a long, unchanging set of tool definitions on each call, while the system prompt is only a sentence. The developer has seen repeated content marked for reuse only on text blocks, so he wonders whether he must paste the tool descriptions into one.

That workaround is unnecessary. Prompt caching in the Claude API C# SDK is marked with a `CacheControl` property, and `TextBlockParam` is just one place that has it. Tool definitions expose it as `Tool.CacheControl`, which matches his situation. The request itself also exposes it at the top level as `MessageCreateParams.CacheControl`:

```csharp
var response = await client.Messages.Create(new MessageCreateParams {
    Model = "claude-opus-5-6",
    MaxTokens = 4096,
    CacheControl = new CacheControlEphemeral(),
    Messages = [new UserMessageParam { Content = "Assign the next pickup." }],
});
```